**Opaque cursors in the Plugins API**

An opaque cursor is a string that marks a position in a list and has meaning only to the server. The Claude Enterprise Plugins API returns one as `next_page` in each list response. A client copies that string, unchanged, into the `page` parameter of the following request and keeps going until `next_page` comes back `null`. Parsing the cursor, modifying it, or building one by hand is not allowed.